Alex Martinez, Director of Global Government Solutions Architecture at AWS, commented in Anthropic's November 30, 2026 announcement: “Government security teams have told us they want frontier AI for cyber defense without giving up the controls their missions require. With Claude Mythos 5.2 in AWS GovCloud (US), verified defenders can find and fix vulnerabilities faster, on infrastructure built for ITAR workloads and operated by U.S. citizens.”